Amara reviews an internal operations agent and asks whether leaving the deployment instructions off its allowlist puts them fully out of reach. It doesn't, and the Claude Agent SDK's limits here are specific.

Skills are `SKILL.md` files on disk, and the `skills` option lists those Claude can invoke in the main conversation. For an unlisted skill, two things hold: the model doesn't see it, and the Skill tool, through which Claude invokes skills, rejects it. Other routes stay open. The skill's files remain on disk and can be reached through the Read and Bash tools. Subagents aren't restricted by the list. And a prompt beginning with `/<name>` still dispatches a user-invocable skill that the list omits. Amara should not treat the option as file access control.